Travis Bryant's weekly forecast skill in Claude Cowork builds its report in the exact format Anthropic's sales leadership wants to read. The page contains top-line metrics, top deals, movers and decliners, and the forecast snapshot rolled up from each first-line manager. The skill deploys it to an internally shared link before Monday's forecast call. Bryant, who runs US mid-market go-to-market at Anthropic, then has the Monday job of adding commentary.